Because `allowed_callers` is an array, a Claude API tool definition can name more than one caller. Listing both values below lets the model call the tool in a `tool_use` block and lets code in a `code_execution_20260120` or later sandbox call it too:

```json
"allowed_callers": ["direct", "code_execution_20260120"]
```

Removing `"direct"` leaves `["code_execution_20260120"]`, which guides Claude to call the tool only from within code execution. A user-defined tool with `strict: true` can't list a code execution caller, and the computer use and browser use toolsets accept only `["direct"]`.